**`app.downloadFile` in MCP app widgets**

`app.downloadFile({ name, mimeType, content })` performs a download mediated by the host. An MCP app widget needs this `@modelcontextprotocol/ext-apps` method because its iframe sandbox blocks a direct `<a download>`. The `content` field is a base64 string. Anthropic's `build-mcp-app` skill illustrates it with a CSV export, building the text from `rows` and encoding it with `btoa(unescape(encodeURIComponent(csv)))`.

```js
const csv = rows.map((r) => Object.values(r).join(",")).join("\n");
app.downloadFile({
  name: "export.csv",
  mimeType: "text/csv",
  content: btoa(unescape(encodeURIComponent(csv))),
});
```